**Do I have to drop my tools to get reliable compaction?**

*A colleague told me the only cure for empty compaction summaries is removing `tools` from the request. That would gut our agent. True?*

Your tools can stay. With threshold compaction, the beta Messages API feature enabled by a `compact_20260112` edit, a request that defines `tools` can return a `compaction` block with `content: null`. That happens when a tool gets called during the internal summarization step in place of a written summary. The prevention is to set the compaction `instructions` to a prompt that states explicitly that the model must not call tools while summarizing.

One exception applies: a message thread doesn't accept `instructions`. If your agent runs on message threads, this fix isn't available to you.